# Inventory: files on disk that secret store and sign-in settings point to

Several settings of a self-hosted Claude Managed Agents server hold a path instead of a value. Credentials never go in the YAML settings file itself. This inventory lists the paths used for HashiCorp Vault and for single sign-on.

## With `secret_store.type: hashicorp_vault`

Three of these files belong to a login method. The methods are `token_file`, `kubernetes`, and `approle`, and exactly one is set.

**`secret_store.token_file`** holds a Vault token. A separate process, Vault Agent for example, is responsible for keeping that token current.

**`secret_store.approle.secret_id_file`** holds the AppRole role's `secret_id`. The `approle` method requires it along with `secret_store.approle.role_id`. Vault's mount for this method is `approle` unless `secret_store.approle.mount_path` says otherwise.

**`secret_store.kubernetes.service_account_token_file`** is the service account token that the server shows Vault each time it logs in. It has a default path, `/var/run/secrets/kubernetes.io/serviceaccount/token`. The method also requires `secret_store.kubernetes.role`, a Vault role bound to the server's service account, and `secret_store.kubernetes.mount_path` defaults to `kubernetes`.

**`secret_store.ca_cert_file`** is not a login method. It is a PEM file with the certificate authority that signed the certificate of the Vault server, whose `https://` URL goes in the required `secret_store.address`. The remaining Vault settings are not files: `secret_store.mount` is the KV version 2 engine's path (default `secret`), `secret_store.namespace` is a Vault Enterprise namespace holding the mount and login method, and `secret_store.prefix` must end with `/`.

## In an `auth.issuers` entry

**`jwks_file`** is a JSON Web Key Set file with an OpenID Connect issuer's signing keys. With it, the server never contacts the issuer. Without it, the server fetches keys from the `issuer_url` host and from the `jwks_uri` host in the issuer's discovery document, and a network that restricts outbound connections has to admit both.